The availability of `eager_input_streaming`, the tool field that lets Claude's tool input stream in fragments as it is generated, spans all models on these platforms:

- Claude API
- Claude Platform on AWS
- Claude Models on Google Cloud (Anthropic managed)
- Vertex AI
- Microsoft Foundry
- Amazon Bedrock, where older deployments of Opus 4.5 / 4.6, Sonnet 4.0 / 4.5 and Haiku 4.5 have returned a 400

Platform support does not cover intermediaries. A proxy or gateway sitting in front of the API may reject the field.